**Waiting on a technician versus never asking one**

A diagnosis still waiting on a technician differs from one folded into the log with that pause skipped, and the claude-for-manufacturing plugin's report and dashboard show which it is. Three cases are possible: `pending`, when the chain has paused and is waiting; `skipped`, when there was no technician step (a test, a demo, or an immediate fold-in); and `confirmed`, when the technician returned and confirmed or corrected the cause. The downtime record stores this explanation of why a diagnosis remains advice in the required enum `technician_step`.